**SIGNALING_HAND_SHAKE_REQ, SIGNALING_HAND_SHAKE_RESP and CLIENT_READY_ACK in Zoom RTMS**

`SIGNALING_HAND_SHAKE_REQ` (`msg_type` 1) is the initial handshake that a client sends on the Zoom RTMS signaling WebSocket, the control-plane connection. `SIGNALING_HAND_SHAKE_RESP` (`msg_type` 2) is the server's reply, and it carries the media URL. Later the client sends `CLIENT_READY_ACK` (`msg_type` 7) on the same signaling socket to announce that it is ready to receive media. These definitions come from the manual WebSocket example in the RTMS skill of the partner-built Zoom plugin in anthropics/knowledge-work-plugins, which sends the acknowledgement like this:

```javascript
signalingWs.send(JSON.stringify({
  msg_type: 7,              // CLIENT_READY_ACK
  rtms_stream_id: streamId
}));
```